Front-desk software for a hotel, written in C#, lets Claude upgrade guests to better rooms. A manager clicked "no" on one upgrade, the app pushed a denial into the conversation, and the booking changed regardless.

The app uses the tool runner (beta) in the Claude API C# SDK, which calls the API, executes tools and returns results to Claude automatically. Its `runner.PushMessages(...)` method doesn't stop a tool function from running, so a denial sent from the loop cannot protect the booking.

The approval gate has to sit in the tool's `Run` method. `Run` checks the manager's decision first. On a "no" it skips the upgrade and returns a "user declined" result, which the runner feeds back to Claude. Gating inside the function works in every SDK. The team could also switch to a manual agentic loop, the recommended option for human-in-the-loop approval.